The scvi-tools skill's sysVI reference (bio-research plugin, `anthropics/knowledge-work-plugins`) detects unbalanced cell types by checking the cell type distribution per system, where a system is a technology or study. It does so with a pandas cross-tabulation using `normalize="index"`. If the distribution is very unbalanced, the reference suggests either subsampling to balance it or using scANVI with labels to preserve rare cell types.

```python
import pandas as pd

ct_dist = pd.crosstab(adata.obs["system"], adata.obs["cell_type"], normalize="index")
print(ct_dist)
```